Round after round, the developer of a Claude-powered autocomplete for sales emails tried to speed it up by altering a single thing: the model one week, `effort` the next, then `thinking`. She never learned how those settings perform together.

A hill-climb loop that makes one change per round against a fixed eval cannot test combinations. When cutting latency is the goal, a latency search comes first. It measures model, effort and thinking together, then tries the other changes in combination on the best of those configurations. The hill-climb loop keeps two jobs in this arrangement. It provides saved state for the work, and it climbs prompt-text changes once the search has fixed the model and effort.